**MongoDB Atlas (Managed MCP): Scope and Contents**

MongoDB Atlas (Managed MCP) is a plugin listed in the Claude marketplace. It has one target and one route to it: it connects to MongoDB Atlas clusters only, and it does so through the Atlas Managed MCP Server. The listing sends two groups of users elsewhere. People who run a different MongoDB deployment, and people who want to run a local MongoDB MCP Server, should install the MongoDB (Self-Managed MCP) plugin instead.

Access begins with signing in to an Atlas account. According to the listing, a signed-in user can explore data, manage collections, optimize queries, and generate code that follows MongoDB best practices. The same sign-in also covers administration of Atlas resources, such as clusters, projects, database users, and network access.

Eight skills are included with the plugin:

1. `mongodb`
2. `mongodb-atlas-stream-processing`
3. `mongodb-connection`
4. `mongodb-natural-language-querying`
5. `mongodb-qe-size-estimation`
6. `mongodb-query-optimizer`
7. `mongodb-schema-design`
8. `mongodb-search-and-ai`

The first of these carries the plain name `mongodb`, and its description calls it the official skill for MongoDB and Atlas. Its intended moment comes early in a project, before a database or tech stack has been chosen. The description names two such situations: starting an app or service, and adding storage to one that already exists.